Mei prototyped an agent in a Python script, and her web team now wants it inside their TypeScript project. She is about to copy her settings across word for word.

The settings carry over, but their spelling changes. Claude Agent SDK options use snake_case in Python and camelCase in TypeScript. Python's `allowed_tools` becomes `allowedTools`, `permission_mode` becomes `permissionMode`, and `system_prompt` becomes `systemPrompt`. Values such as the tool names and `"acceptEdits"`, the mode that auto-approves file edits, stay identical.

Her Python version:

```python
options = ClaudeAgentOptions(
    allowed_tools=["Read", "Glob"],
    permission_mode="acceptEdits",
    system_prompt="You are a senior Python developer. Always follow PEP 8 style guidelines.",
)
```

The equivalent fields inside the TypeScript `query` call:

```typescript
options: {
  allowedTools: ["Read", "Glob"],
  permissionMode: "acceptEdits",
  systemPrompt: "You are a senior Python developer. Always follow PEP 8 style guidelines."
}
```